# Fifteen Principles for Marketplace Slash Commands

A Claude Code slash command is a Markdown file, with optional YAML frontmatter, that defines a command. Commands written for one person's own use have a known environment and a known user. Commands distributed through a marketplace have neither, so they must work across environments and serve people the author has never met.

The plugin-dev plugin in the GitHub repository anthropics/claude-plugins-official addresses this in its command-development skill. One of the skill's reference files, `marketplace-considerations.md`, closes with a best practices summary for commands meant for marketplace distribution. The summary contains fifteen principles, arranged in three groups of five.

**Distribution Design** is the first group. Its principles are Universal, Self-contained, Graceful, Forgiving and Helpful. They concern how a command behaves on someone else's machine and in someone else's hands: across platforms, with missing features, and after user mistakes.

**Marketplace Success** is the second group, made up of Discoverable, Professional, Reliable, Maintainable and User-focused. These principles cover whether people can find the command, how it presents itself, and how it is kept up after release.

**Quality Standards** is the third group, and it lists Complete, Tested, Secure, Performant and Ethical. These describe the condition of the command itself, from documentation and testing to safety, speed and respect for users.

| Group | Five principles |
|---|---|
| Distribution Design | Universal, Self-contained, Graceful, Forgiving, Helpful |
| Marketplace Success | Discoverable, Professional, Reliable, Maintainable, User-focused |
| Quality Standards | Complete, Tested, Secure, Performant, Ethical |

The reference says that with these considerations, commands "become marketplace-ready and delight users across diverse environments and use cases."